An online candle shop returned a customer's payment after a shipment broke. Reviewing the month, the owner finds a negative line in the PayPal report and wonders whether it signals an error in her books.

The month-end-prep skill, part of Anthropic's Small Business plugin, addresses this in its settlements reference. PayPal refunds appear as negative amounts with `transaction_type` equal to `T1107` or `T1114`. A refund should offset the original sale, so a negative line of that type is expected. The reference says not to flag a refund as a discrepancy against the QuickBooks register unless there is no corresponding QuickBooks credit. For the candle shop, the check is whether QuickBooks holds a credit for that refund. If it does, nothing is flagged. If the credit is missing, the refund is a discrepancy to raise.